`BedrockMantleBackend` and `BedrockBackend` are the two Amazon Bedrock backends in the Anthropic Java SDK, and each serves a different endpoint. `BedrockMantleBackend` is for the `bedrock-mantle` endpoint, while `BedrockBackend` is for the `InvokeModel` API on the `bedrock-runtime` endpoint. Both classes offer `fromEnv()` and `builder()`, and both come from `com.anthropic:anthropic-java-bedrock`, which is installed alongside `anthropic-java`. A client for `bedrock-mantle` is built this way:

```java
AnthropicClient client = AnthropicOkHttpClient.builder()
    .backend(BedrockMantleBackend.fromEnv())
    .build();
```